`claude -p --resume <name>` was improved in Claude Code 2.1.101 to accept session titles, specifically those set via `/rename` or `--name`.

```
claude -p --resume <name>
```

The same version made settings more resilient. An unrecognized hook event name in `settings.json` no longer causes the entire file to be ignored, as it did before the release.